`applyFlagSettings()`, the TypeScript Agent SDK method that changes settings on a running session in streaming input mode, applies several keys on the next turn and not during the current one. These are `ultracode`, `permissions` rules, `permissions.additionalDirectories`, `hooks`, `skillOverrides` and `agent`. The `fastMode` key follows a slightly different schedule: it applies by the next turn, and it can apply sooner when you turn it off.